**Can we skip the registry and push a `%LOCALAPPDATA%` SSH client path to Claude Desktop from our bootstrap server or admin console?**

No. For a per-user OpenSSH client (Claude Desktop 4.4212.0 or later, Windows), machine policy must hold the unexpanded `sshClientPath` as a `REG_SZ` value. Claude Desktop accepts the path from a bootstrap response only if machine policy has the same value, character for character. A value from an admin console organization is rejected even when machine policy matches.

If you run a bootstrap server, return both `sshClientPath` and `sshTransport` to Windows devices only, and write each backslash twice in JSON:

```json
"%LOCALAPPDATA%\\Programs\\Git\\usr\\bin\\ssh.exe"
```